The organizations, roles, groups, effective-settings and Security posture endpoints of the Claude Compliance API share one scope requirement: `read:compliance_org_data` or `read:org_audit`. Without either, they return a 403 with type `permission_error`. A Compliance Access Key triggers the error if it was created without `read:compliance_org_data`. A Console Admin API key triggers it because keys created on the Claude Console Admin keys page can't hold that scope. In both cases, create a new Compliance Access Key with `read:compliance_org_data` selected.